**How to confirm that OneLogin sends Claude two different emails**

To prove that a Claude access problem comes from mismatched emails, an admin of an Enterprise plan or Console organization using SCIM provisioning needs three pieces of evidence. One is whether a person's Username and Email differ, visible in Users → [User]. Another is the field behind the SAML login's email attribute, found on the SSO tab through More Actions → Edit SAML Response or under SAML Attribute Statements. The third is the field mapped to email for SCIM, listed in Applications → [Claude app] → Parameters.